To make an organization's own plugin marketplaces show up in Claude Desktop, administrators of third-party (3P) deployments could, from v1.17377.1 on 2026-06-30, name git repositories in managed configuration. Users then found them in the plugin Directory under the Organization tab, and a marketplace refreshed on its own after its repository changed. The key that held these repositories was `allowedPluginMarketplaces`, which later release notes marked as beta.